# The demand-draft skill and its pre-draft gate

The litigation-legal plugin in the GitHub repository anthropics/claude-for-legal includes a skill called demand-draft, invoked as `/demand-draft`. It turns a completed demand intake into a demand letter and is gated on a checklist for privilege, FRE 408 (the federal rule on settlement communications), waiver and admission. A run produces a .docx draft, a post-send checklist and an offer to create a matter. The skill is meant for moments when a user says "draft the demand" or "write the [type] letter", or has a finished intake ready to become a sendable draft.

By the skill's own account, most of its value lies in refusing to draft until privilege, waiver, admission and settlement-communication posture have been consciously addressed. The failure it guards against is a letter that waives privilege or constitutes an admission because no one paused to check.

That refusal takes the form of a pre-draft gate with seven items:

1. Privilege filter
2. Admission risk
3. Accord-and-satisfaction
4. FRE 408 posture
5. Waiver scan
6. Tone
7. Factual accuracy

The workflow instructs Claude not to proceed to drafting until each of the seven has been engaged.

Privilege also governs how the finished documents are labeled. The demand letter is an external deliverable that goes to the counterparty, so it must not carry the header `PRIVILEGED & CONFIDENTIAL — ATTORNEY WORK PRODUCT — PREPARED AT THE DIRECTION OF COUNSEL`. The intake file and the post-send checklist are internal work product, and both of them do carry that header.